**From a user's question to Claude's final answer with tools**

Reaching a final answer with tools on the Claude API starts by sending the user's message together with the tools that are available. What comes back may be text, requests to run tools, or a mix of the two. The application runs every requested tool, builds a result block for each, and returns those blocks in a user message. It keeps cycling until the final answer arrives, and this whole sequence is the multi-turn tool workflow.